A furniture marketplace bought a spend-tracking tool whose setup form has a single box for a secret. The engineer connecting it holds the admin role in the company's Claude Console organization and needs something to paste in.

A Console Admin API key, a stored secret that belongs to the organization, fits a tool that takes only a key. He creates it this way:

1. Sign in to the Claude Console and go to the Admin keys page, `platform.claude.com/keys/admin-keys`.
2. Click **Create admin key**.
3. Name the key and select a key expiration.
4. Click **Add**.
5. Copy the displayed secret, which starts with `sk-ant-admin01-`, and store it in a secrets manager.

The full secret is shown only once, so he copies it before leaving the page and fills in the tool's form from the stored copy.